Does a team need one link for the Google managed platform and a second for the Anthropic managed one? It doesn't: both versions of Claude Models on Google Cloud are included when the project that holds them is linked to the Anthropic organization. When the Anthropic managed version is set up after linking, a refresh in the Verification Portal verifies the project again and connects its new Claude Platform organization, a step the team can't reverse itself. This is the Google Cloud project type of linked cloud account.